Message Batch requests accept most of what a regular Claude Messages API call accepts, including vision, tools and caching. A Message Batch request is one entry in a batch processed asynchronously by the Message Batches API. Async tools are an exception: a batch request can't use the wait tool and can't put `status` on a `tool_result`. It also can't set `stream`, `speed`, `fallbacks` or `max_tokens: 0`.